Getting a link that lets other people read a Claude conversation takes two clicks, both on buttons labeled "Share". The first is in the chat's upper right corner, and the second appears in the pop-out that follows. Once the chat is shared, its snapshot is viewable by anyone who has the link. Users on Team and Enterprise plans have no public sharing. Their chats go by default only to other members of their organization, plus specific outside people if an admin allows such invitations.